**Connectors in Claude: what they are and what they run on**

Most of a person's work lives outside a conversation with Claude. The quarter's numbers are in a spreadsheet, a decision is recorded in an email thread, and deadlines sit in a project tracker. A connector is a link between Claude and one of the tools that holds this work. With a connector in place, the person asks about the real file or thread. There is no need to paste in a copy or rebuild the context each time a conversation begins.

What Claude can do through a connector depends on two things: the connector itself and the permissions the user grants. Within those limits, and without leaving the conversation, Claude can search files, retrieve documents, analyze data, create new content, update records and execute tasks in the connected applications. Claude takes actions only where the connector allows them.

Connectors are powered by the Model Context Protocol (MCP), an open standard. A useful comparison is USB-C for AI: one consistent interface through which Claude connects to many different applications. Because the standard is open, developers can build a connector for any tool.

There are two types of connector:

- **Web connectors** link Claude to cloud services, including Google Drive, Gmail, Notion, Slack, Asana, Linear and Stripe.
- **Desktop extensions** run locally on the user's computer through the Claude Desktop app and give Claude access to local files and native applications.